`Ctrl+V` pastes an image from the clipboard into Claude Code, as do `Cmd+V` in iTerm2 and `Alt+V` on Windows and WSL. The paste inserts an `[Image #N]` chip at the cursor, which lets you reference the image positionally in your prompt. WSL binds both `Ctrl+V` and `Alt+V`, and `Alt+V` is the one to press when the terminal intercepts `Ctrl+V`.